**One scheduled task, seen through CMEK on Claude Enterprise**

The unified Claude experience brings chat and Cowork together, and it includes scheduled tasks. A single task shows how a customer-managed encryption key (CMEK), the organization's own key, divides data and features on Claude Enterprise.

Suppose a member creates a task named "Monday project digest." The organization's key encrypts the task's name, its instructions, and the content of every run. The same key encrypts the member's chats in the unified experience, whether they take place on the web, in Claude Desktop, or in the mobile apps.

Standing instructions that belong to the member's account are treated differently. Cowork **Global instructions** and the **Instructions for Claude** section of Personal preferences are set at the account level and shared across all of that user's organizations, and Anthropic's key encrypts them. The member's name, email address, profile picture, and device names also stay under Anthropic's key.

Two features are missing when the task runs in the cloud. The first is Computer access, the setting that lets Claude use a member's computer in cloud runs of scheduled tasks and in chats on the web or in the mobile apps. A CMEK organization has it off and cannot turn it on. The setting doesn't govern chats in Claude Desktop on that computer. Use of a member's browser belongs to Claude in Chrome, whose setting is reached from the Claude in Chrome item under **Organization settings** in claude.ai.

The second is OpenTelemetry export from Cowork sessions in the cloud, which is off. In the unified experience, the gap covers cloud runs of scheduled tasks and the part of a chat that runs in the cloud.